Someone who wants a plan for a Minecraft build, say a lighthouse, a castle or a cottage, can describe it to Claude and get back something to build from. The plugin that offers this is called House Blueprints for Minecraft, and it appears in the Claude marketplace on claude.com. According to its listing, it is not an official Minecraft product, and neither Mojang nor Microsoft has approved it or is associated with it.